**I've used Terraform for years, so let me check something. With Anthropic's provider I can see which roles a group has, but I can't attach them from the group resource. Is that right?**

Yes, that is right. The `anthropic_rbac_group` resource in the Anthropic Terraform provider has an attribute named `role_ids`, a List of String containing the RBAC Role IDs attached to that RBAC Group. It belongs to the resource's read-only attributes, so it reports the attachments rather than setting them.

Role attachment is managed in the admin settings and is read-only on this API. To change which roles a group holds, make the change in the admin settings.